**Q: Statistics class was a long time ago. What steps does Claude follow for a significance test under the Data Analyst plugin, and what do H0 and alpha mean?**

Anthropic's Data Analyst plugin includes a statistical-analysis skill that gives Claude a five-step framework. It begins with the null hypothesis, H0, which says there is no difference and is the default assumption. Next comes the alternative hypothesis, H1, which says there is a difference. The third step is choosing a significance level, called alpha, typically 0.05, meaning a 5% chance of a false positive. The fourth is computing a test statistic and a p-value. The last step is interpretation: if p < alpha, H0 is rejected, which counts as evidence of a real difference.